A Skill meant for one particular project in Claude Code goes in `.claude/skills/`, which makes it project-based. A Skill meant for your own use goes in `~/.claude/skills/`, which makes it personal. Skills can also be shared through Claude Code plugins. Together these options make up the sharing scope of custom Agent Skills in Claude Code, where a Skill is a directory containing a `SKILL.md` file rather than an API upload.

```text
.claude/skills/pdf-processing/SKILL.md      project-based
~/.claude/skills/pdf-processing/SKILL.md    personal
```